"This one is cheap and that one is expensive," a founder told the banker who was turning her notes into a slide comparing two acquisition targets. The banker needs to say the same thing in language suited to investment banking (IB) materials.

The IB Terminology Reference, which belongs to the ib-check-deck skill of the pitch-agent plugin in Anthropic's GitHub repository anthropics/financial-services, covers both words in its table of casual-to-professional replacements. For "cheap valuation" it offers two choices, "attractive valuation" or "valuation discount". For "expensive" it offers one, "premium valuation". On the slide, the banker can describe the first target as having an attractive valuation or a valuation discount, and the second as carrying a premium valuation.